**Q: Which setting covers screenshots of other apps in Claude Desktop on 3P? I think it has to do with Quick Entry.**

It does. The key is `quickEntryScreenshotsEnabled`, named "Allow screenshots of the screen and other apps" in the app. It is one of three Quick Entry keys in the managed configuration for Claude Desktop on 3P (third-party). The others are `quickEntryFileSharingEnabled` ("Allow sharing files open in other apps") and `quickEntryDefaultShortcut` ("Default Quick Entry shortcut").

You'll find all three in the Capabilities category, and all three also work with the Admin Console. The standard routes apply too: an MDM profile, the local configuration file or a bootstrap server, unless a label on the key's entry says otherwise.